`$.session.root()` is how the `Read` hook of Claude Code's agents-md mod learns the project root, and it is read live. As a result `/cd`, a host's directory change and worktree moves are followed, and a moved root starts over both the delivered sets (the record of nested `AGENTS.md` files already attached) and the decision on falling back to `AGENTS.md`. A file outside the root gets nothing. Nothing is attached anywhere in runs where the engine attaches nothing to a turn: `--bare` with its `CLAUDE_CODE_SIMPLE`, or `CLAUDE_CODE_DISABLE_ATTACHMENTS`, both read on every Read through `$.env.get`.